**Same params object with no messages, two call paths, two different failures. Streaming and non-streaming should act the same in the Anthropic Java SDK, shouldn't they?**

Not when `messages` is forcibly omitted. Take this Messages request, where `JsonMissing.of()` tells the builder to leave out a required parameter:

```java
import com.anthropic.core.JsonMissing;
import com.anthropic.models.messages.MessageCreateParams;
import com.anthropic.models.messages.Model;

MessageCreateParams params = MessageCreateParams.builder()
    .maxTokens(1024L)
    .model(Model.CLAUDE_OPUS_5_6)
    .messages(JsonMissing.of())
    .build();
```

The object builds, with no `messages` in it. Passed to `create()`, it gets an error back from the Claude API. Passed to `createStreaming()`, it makes that method throw an exception for the omitted `messages`. The two methods do agree on `model` and `maxTokens`: each throws an exception if one of those is omitted.